**Renewing a tunnel certificate across more than one install**

A Claude Enterprise MCP tunnel with several installs needs the renewal work repeated on every one of them. Each install receives both files, a new `tls.crt` and a new `tls.key`, issued by your certificate authority in line with the server certificate requirements and checked before deployment. Confirmation is per install as well: no more than 2 minutes after the files are written, that install's `mcp-proxy` log should contain the line `TLS certificate reloaded`.